**Matching batch answers to their inputs**

A code reviewer at an auction house flags one line in a pull request: a counter, `i++`, used to pair Claude's lot descriptions with the lots that were submitted together. The author assumed that the fifth answer belongs to the fifth lot.

That assumption is unsafe with the Message Batches API, which processes a group of requests as one batch. In the Anthropic C# SDK, results from `ResultsStreaming` can come in any order. The dependable link is `item.CustomID`, the custom ID that was set on the request when the batch was created. If lot 17 went in with `CustomID = "lot-17"`, its result carries `"lot-17"` wherever it lands in the stream.

```csharp
await foreach (var item in client.Messages.Batches.ResultsStreaming(batch.ID))
{
    string lotKey = item.CustomID;
    Console.WriteLine($"Result for {lotKey}");
}
```

The fix is to drop the counter and look up each lot by that key.